An auction house needs lot descriptions from Claude Opus 4.6 through Amazon Bedrock, and its team hasn't chosen between Python and TypeScript. Anthropic's `AnthropicBedrock` client looks much alike in both. Python imports it from `anthropic`:

```python
from anthropic import AnthropicBedrock

client = AnthropicBedrock(aws_region="us-west-2")
message = client.messages.create(
    model="global.anthropic.claude-opus-4-6-v1",
    max_tokens=256,
    messages=[{"role": "user", "content": "Describe a 1920s mantel clock."}],
)
```

TypeScript uses a default import from a separate package:

```typescript
import AnthropicBedrock from "@anthropic-ai/bedrock-sdk";

const client = new AnthropicBedrock({ awsRegion: "us-west-2" });
const message = await client.messages.create({
  model: "global.anthropic.claude-opus-4-6-v1",
  max_tokens: 256,
  messages: [{ role: "user", content: "Describe a 1920s mantel clock." }]
});
```

`aws_region` or `awsRegion` picks the AWS region that receives the request. The latest SDK sends API version `2026-10-21`, which models numbered 4.6 or lower don't support on Bedrock and can answer with a 400 error. For them, install `"anthropic[bedrock]<2"` or `@anthropic-ai/bedrock-sdk@0`.